**A metric of "files scanned" that runs too high (Inference hooks file checks, beta)**

Suppose an AI security server for a Claude Enterprise organization adds one to a counter for each upload request it answers. The total can exceed the number of files that members uploaded. Attaching one document to a chat or project can trigger two unlinked requests, and re-uploading an identical file triggers a fresh one. Each request needs its own allow or deny and arrives with a distinct `request_id`. The counter is measuring file frames, the Inference hooks request type for uploads, and frames should not be counted as files.